**Questions and answers: after an nf-core run stops**

These answers describe the nextflow-development skill in Anthropic's bio-research plugin (knowledge-work-plugins repository), which runs the nf-core pipelines rnaseq, sarek and atacseq through Nextflow.

*How can a user tell that the run finished?* Step 6, Verify Outputs, lists the MultiQC report and searches the log:

```bash
ls results/multiqc/multiqc_report.html
grep "Pipeline completed successfully" .nextflow.log
```

*What if it failed?* The `-resume` flag continues from a checkpoint, and the skill resumes a failed run this way:

```bash
nextflow run nf-core/<pipeline> -resume
```

*What do the other key flags of `nextflow run` do?* The version is pinned with `-r`. An iGenomes key goes to `--genome`. Docker is selected with `-profile docker`, or `singularity` is used for HPC (high-performance computing).

*Where are the variant and peak files?* After sarek, look in `results/variant_calling/*/` for VCF files and `results/preprocessing/recalibrated/` for BAM files. After atacseq, `results/macs2/narrowPeak/` holds the peak calls and `results/bwa/mergedLibrary/bigwig/` holds the coverage tracks.

*Who is responsible for verifying the results?* The user is. The skill's disclaimer says that users must verify analysis results and make sure their computing environment meets pipeline requirements. It describes the skill as intended for educational and research purposes, and not to be considered production-ready without appropriate validation for the specific use case.

*Does Anthropic or nf-core vouch for the output?* Anthropic does not guarantee the accuracy of bioinformatics outputs, and the disclaimer tells users to follow standard practices for validating computational analyses. The integration is not officially endorsed by or affiliated with the nf-core community.